The Claude Agent SDK needs no separate authentication setup once a Workload Identity Federation profile is configured, and neither does Claude Code. A profile is a named configuration file read by the Claude SDK and the `ant` CLI. Both tools honor the same order for resolving the active profile name: `$ANTHROPIC_PROFILE` first, the contents of `<config_dir>/active_config` second, and the literal name `default` third.